Component View and Client View are the two UI options of the Zoom Meeting SDK for web, as described by the `build-zoom-meeting-sdk-app` skill in the partner-built Zoom plugin for Claude. Component View is an extractable, customizable UI that embeds the meeting in a div. Client View is the full-page Zoom UI experience. Both present Zoom's own interface with customization options.